**Ordering question: when a prompt for Claude has a role, a task and an output format, what usually comes first?**

A workable pattern is role, then task, then format specification. Two example prompts for consistent Claude output both open that way:

```text User
You're a Customer Insights AI. Analyze this feedback and output in JSON format with keys: ...
```

```text User
You're an insightful Sales Intelligence AI. Generate today's sales report.

Structure the report like this:

<report>
...
</report>
```

In the first, the JSON keys come directly after the task, and the feedback to analyze follows them. In the second, a full XML template comes after the role and task. For JSON that must follow a schema, structured outputs is the recommended feature unless you need more flexibility.